# Tab, Return, and Shift+Tab for opening a Claude artifact

Tab and Return open a Claude artifact from a conversation without a mouse. Press Tab until you reach the artifact, then press Return (labeled Enter on Windows keyboards). The artifact opens in a panel beside the conversation, and focus, meaning the place your next key press goes, moves to that artifact panel. Further presses of Tab step through the buttons in the panel's header and then enter the artifact itself. Shift+Tab goes back from the artifact to the header.